# Decision guide: header, body or both for a Managed Agents vault secret

In Claude Managed Agents, an `environment_variable` vault credential reaches the sandbox as an opaque placeholder that is replaced with the real secret as the request leaves. It is unavailable with self-hosted sandboxes. Whether the replacement happens in request headers, the request body or both is governed by `injection_location`, an optional `{header: bool, body: bool}` object placed in `auth` next to `networking`.

**Does the service read its key from a header?** Most services do. Choose header-only, the narrower configuration:

```json
{ "injection_location": { "header": true } }
```

On a create call, supplying the object makes any field you leave out default to `false`, so this yields a header-only credential. The reason to prefer it is exposure. Request bodies are often built from content the agent is working with, which makes the body the broader surface.

**Does the service expect the key in a form or JSON field?** Then `body` has to be enabled. A placeholder found in a disabled location is left exactly as it is: it is not swapped for the secret and it is not removed, so the third party receives the literal placeholder string.

**Do you need both?** Set both fields to `true`, or leave `injection_location` out of the API create request altogether, which turns on both locations. Be aware that forgetting the field in an API create call therefore gives the widest setting, not the narrowest.

| Service reads the key from | `injection_location` on API create |
|---|---|
| A header | `{"header": true}` |
| The body only | `{"body": true}` |
| Both places | field omitted |